The Planday integration for Claude, currently in early access, supports two ways of working on a schedule. A user can draft, assign and publish shifts individually. Alternatively, the user can ask Claude to factor in upcoming events, which helps in coordinating the next week's schedule. Both happen through conversation with Claude, connected to the user's Planday account.